Amara runs operations for a grocery delivery service whose shopping agent launched last month. It passed its tests before release, but she wants to know how it does with real customers. The run pattern in the commerce-evals skill (commerce-builder plugin, repository anthropics/commerce-agents) has a row for production: a judged sample of live traffic, scored against the same rubrics as the eval suite.

A rubric in this skill is one PASS condition and one FAIL condition, and it goes to a judge model. The skill calls for one judge call per dimension, such as budget respected, no invented availability, or trade-off stated. In production the deciding signal is the trend per dimension. Amara's team samples live conversations, sends them to the judge with the suite's existing rubrics, and follows how each dimension moves over time.